**Q: Claude says GitHub is connected, but none of the private repos from my company's org are in the list. Why would just those be missing?**

That organization may require single sign-on (SSO). When a GitHub organization requires SSO, each user has to authorize the Claude app for that organization separately, so a colleague's authorization doesn't cover you. Until you authorize it, GitHub filters the organization's private repositories out of your view, even though your connection to Claude is otherwise working.

Look at the repository picker in Claude: when Claude detects this state, it shows a banner prompting you to authorize SSO. The authorization itself is done at github.com/settings/applications, in the Claude entry under Organization access.